**Q: Can our employees' Claude calls just share the ZDR workspace with our eligible customers?**

Keep them out of it. When you separate end customers who are eligible for zero data retention (ZDR) from those who aren't, your company's own usage stays apart from both groups. It goes in a third workspace, account, project or subscription, whichever unit your platform uses.

The advice changes if you plan to adopt Enterprise Frontier Safeguards. In that case, use a separate organization for your own usage, so that you move your traffic only once. Work out that organization's setup with your Anthropic account team before you create it, because a new organization might start without Legacy ZDR.